**How to apply Canopy's palette and typography**

These steps follow the aesthetic guidelines for Canopy, a JIRA-like project management application specified in `prompts/canopy/BUILD_PLAN.md` of Anthropic's archived riv2025-long-horizon-coding-agent-demo repository.

1. **Start from the stated aim.** The guidelines combine a forest canopy palette (deep greens, warm earth tones, amber accents), JIRA-inspired information density with better whitespace, and subtle organic touches such as rounded corners, soft shadows and natural color transitions. The intended result is distinctive, professional and functional, and it avoids typical AI-generated purple gradients, excessive rounded corners everywhere and a generic "modern" aesthetic.

2. **Set the four primary colors.** Forest Green `#1B4332` is the main brand color and is used for the nav bar. Sage `#52796F` is the secondary color. Amber `#D4A373` is the accent for CTAs (calls to action), active states and links. Deep Teal `#2D6A4F` covers hover states.

3. **Soften the page and text.** Use `#FAF9F6`, a warm off-white, for the page background in place of pure white, and use charcoal `#2D3748` for primary text in place of pure black. In the dark theme the page background is `#1A1F2E`.

4. **Declare the font families** as the plan lists them:

```
Headers: "Space Grotesk", system-ui, sans-serif
Body: "DM Sans", system-ui, sans-serif
Monospace: "JetBrains Mono", "SF Mono", monospace
```

5. **Size the text.** Page titles are 24px at font-weight 600, and body text is 14px at font-weight 400. Apply a line height of 1.2 to headers, 1.5 to body text and 1.7 to descriptions and long text.